Anthropic's case study on Lovable, the app-building platform, reported two examples from emergency and humanitarian work. A team in Portugal built a coordination platform on Lovable to respond quickly to multiple weather emergencies. Doctors Without Borders staff working in the Amazon jungle run scheduling and inventory on software that they built and adjust themselves as they use it.